A golf course's irrigation agent reads moisture sensors and opens valves through tools. Its developer wrote a helper that rebuilds each model reply before the next call: tool calls go first, anything blank is discarded, and only the last reasoning block is kept. On Claude Opus 5.6, the request carrying the sensor readings back returns a 400 error.

The helper is the cause. In a Claude Opus 5.6 tool-use loop on the Messages API, the assistant message that goes back with tool results must be echoed as it was received. Thinking blocks that are edited, reordered or partly dropped return a 400 error. Empty blocks must stay too, and this matters because `thinking` blocks on Claude Opus 5.6 are empty by default and look disposable.

The fix is to remove the helper, append the assistant message untouched, and then add the tool results after it.